**Plugin's pinned and CI is wired up. What should each build run do, and when is it okay to promote?**

With the Claude Enterprise Plugins API, a pinned plugin stores uploads without serving them, so each run decides whether to promote, meaning make the build the served version. Record the plugin's `latest_version_id` first, then upload:

```
POST /v1/organizations/plugins/{plugin_id}/versions
```

Next, check the new version's `content_scan`, the content scan result:

- `null`: no scan exists to check, so you can promote.
- `completed` with `pass` or `warn`: you can promote.
- Anything else: skip promotion in this run and keep the version's ID.

A run that promotes nothing should still set `served_version_id` to the version you want served, using `POST /v1/organizations/plugins/{plugin_id}`.